`client.Files` and `client.Beta.Files` split the work of collecting Claude Managed Agents (beta) session files in the Anthropic Go SDK. The session-scoped listing runs through `client.Beta.Files`, while the download of a file whose `Downloadable` field is true runs through `client.Files`. `Download` returns a response; its `Body` is read with `io.ReadAll` and then closed.

```go
resp, err := client.Files.Download(ctx, f.ID, anthropic.FileDownloadParams{})
if err != nil {
    panic(err)
}
data, err := io.ReadAll(resp.Body)
resp.Body.Close()
if err != nil {
    panic(err)
}
fmt.Println(len(data))
```